**Trimming history produces an unexpected tool_use_id error**

A deployment bot kicks off a long build, keeps chatting, and crosses its token trigger. Threshold compaction (beta, the `compact_20260112` edit on the Claude Messages API) returns a `compaction` block with a summary, and the bot deletes every earlier message. When it later sends the build's result, the request fails with the `unexpected tool_use_id` error.

The build is an async tool call, one that can have several `tool_result` blocks. Its latest result before the block had `status: "running"`. With the earlier messages deleted, the API had no way to pair the new `tool_result` with the call.

When a call is running at the block, pass the block back as usual and keep all the original messages ahead of it. The build finishing doesn't change that: those messages stay in the list even after the call ends.